A warehouse lead watches volunteers pick through donated pallets of paper goods and pool floats when they could be packing meals. His aging software produces exports, but nobody has time to study them. Montgomery County Food Bank in Texas faced this problem, since about 25% of the pounds entering its warehouse were non-nutritious and its default was to sort everything. Claude parsed exports from the food bank's older inventory system to show which items in mixed loads were worth sorting in house. The food bank then sent pallet-size cartons of the rest to other agencies, which could sort them. The purpose, according to the Claude customer case study, was to keep staff and volunteers focused on food, the organization's primary mission.